Elena's log-analysis agent fills its conversation quickly, and she suspects that one tool returns enormous outputs. She has been pasting transcripts into a spreadsheet to compare sizes.

The TypeScript Agent SDK splits this up in `messageBreakdown`, an optional field of `SDKControlGetContextUsageResponse`, the type returned by `getContextUsage()`. It holds seven totals: `toolCallTokens`, `toolResultTokens`, `attachmentTokens`, `assistantMessageTokens`, `userMessageTokens`, `redirectedContextTokens` and `unattributedTokens`. Two arrays go further. `toolCallsByType` has entries with `name`, `callTokens` and `resultTokens`, and `attachmentsByType` has entries with `name` and `tokens`. Elena can look for the largest `resultTokens` value to test her suspicion. Because the field is optional, her code allows for it being missing.

```typescript
// q is the Query object that query() returned
const { messageBreakdown } = await q.getContextUsage();
for (const t of messageBreakdown?.toolCallsByType ?? []) {
  console.log(t.name, t.callTokens, t.resultTokens);
}
```